Does a Claude Managed Agents agent learn what the user wants instead when its work is cut off? It does not. The agent just halts mid-task, because the event that stops it, `user.interrupt`, is not presented to it as a message. If a person says "stop, review the tests instead", the client has two things to deliver: the interrupt that ends the current work, and then a follow-up `user` event, such as `user.message`, that carries the request to review the tests.